**Are the file bytes embedded in the chat messages response?**

*New here. I fetched a chat from the Compliance API and expected the PDF inside the JSON. All I see is a small object.*

That object is a description of the file, and the content comes from a separate content endpoint. In Anthropic's sample response for Get chat messages (Claude Enterprise only), a `files` entry looks like this:

```json
{
  "id": "claude_file_01UaT9wBcDfGhJkLmNpQrSv7",
  "filename": "dashboard_mockup_v1.pdf",
  "mime_type": "application/pdf",
  "size_bytes": 482133,
  "md5": "56367e4d2705cc9c025ad07424e944f0",
  "created_at": "2026-04-10T08:09:10Z"
}
```

The `generated_files` entries in the same sample carry `id`, `filename`, `mime_type`, `size_bytes` and `md5`, but no `created_at`. To get the file itself, pass the `id` to the content endpoint for the array that listed it.